The nightly Python job that writes trivia questions for a pub-quiz host already builds an `Anthropic` client. The host's developer now has a Bedrock bearer token and would like to send the job through AWS while touching as few lines as possible.

Claude in Amazon Bedrock accepts the standard SDK client on its `bedrock-mantle` endpoint. Set `base_url` to `https://bedrock-mantle.{region}.api.aws/anthropic` with the region filled in, and give the token as `api_key`. The model ID also needs its `anthropic.` prefix.

```python
import os
from anthropic import Anthropic

client = Anthropic(
    base_url="https://bedrock-mantle.us-east-1.api.aws/anthropic",
    api_key=os.environ["AWS_BEARER_TOKEN_BEDROCK"],
)

message = client.messages.create(
    model="anthropic.claude-sonnet-5",
    max_tokens=1024,
    messages=[{"role": "user", "content": "Write five geography quiz questions."}],
)
```

This route handles bearer tokens only. If the job later has to sign requests with SigV4, the AWS signing scheme, it must switch to `AnthropicBedrockMantle`.